**Jotform's remaining tools and the total count**

The Jotform connector's listing in the Claude marketplace names 24 tools. Apart from those for forms, submissions, apps, sign documents, QR codes and embed code, six others appear:

- `search`
- `fetch`
- `upload_file`
- `get_teams`
- `api_request`
- `send_feedback`

The listing gives each of these tools by name only and does not describe what parameters they take.